**Practice postmortem: an order placed from a turn that failed its schema**

This fictional incident involves a TypeScript service that uses the Claude SDK tool runner (beta) with a model later than Claude 5.5 and a tool that places supply orders.

**What happened.** One response didn't match its schema, which is rare, and the turn ended with the stop reason `schema_enforcement_failed`. An order was placed anyway. The team had expected otherwise, since the runner normally leaves a failed turn's tool calls unexecuted and exits its loop at that stop reason unless code changes the messages in that turn.

**Investigation.** The team examined each known exception to that rule.

- *Old SDK.* Versions released before August 26, 2026 can run the calls, even an unfinished one. The service was on the latest version, so this was ruled out.
- *Explicit execution.* `generateToolResponse()` (`generate_tool_call_response()` in Python) runs the calls. The service never called it.
- *Re-adding the turn.* In TypeScript and PHP, the runner runs the calls if `pushMessages()` or `setMessagesParams()` adds the turn as the last message. The service added nothing.
- *Eager execution.* With `runToolsEagerly` on (`run_tools_eagerly` in Python), a complete call can run before the turn stops. This option was enabled, and it was the cause.

**Actions.**

1. Turn `runToolsEagerly` off, because the ordering tool has side effects.
2. Inspect the final message for `schema_enforcement_failed`, and retry with a new runner that omits the failed turn.
3. Handle a parse error as well, which the runner can raise instead when a JSON output format is in use.
4. Require a check that the stop reason is `tool_use` before any hand-written code executes a tool call.